Claude Code is designed around conventional software engineering environments. In its May 14, 2026 article "How Claude Code works in large codebases," Anthropic describes such an environment by three traits: engineers are the primary codebase contributors, the repository uses Git, and the code follows standard directory structures. Anthropic says that most large codebases fit this mold.